Once a worker proves the last gap in a derivation, in exactly the wording the previous round gave it and with nothing else outstanding, the goal counts as fully proved in `/math-proof:siege`. The judge of this math-proof plugin skill marks [GOAL] PROVED in the ledger (REFUTED when the line pursued is a disproof). The verify queries that audit the result must contain the entire chain and not only the new piece, so the arguments of the cited entries and the proof of the missing statement are spliced in from their answer files.